Access Transparency, the Compliance API record of human access to covered content by Anthropic personnel, is not available on request for platform deployments. A platform deployment here means a platform that serves Claude to its own end users. Attaching a customer-managed key can turn the feature on. A platform operator can contact its Anthropic account representative to discuss the use case.